Counting Claude's streamed status lines to drive a "step 2 of 5" bar is unreliable, and so is running a regular expression over them or assuming that they are in English. Their number, their wording and their language are all subject to change, so code shouldn't parse them. These lines are thinking titles, which the Claude Messages API provides in beta to streamed requests that set `thinking.display` to `"titles"` and send `thinking-display-titles-2026-12-01`.